Anthropic's guide "The AI Investment Firm" groups fundamental long/short and multi-manager firms together and suggests three places for them to start with Claude: coverage models in Excel, overnight earnings work, and the portfolio manager's morning brief. The guide also names a process distinctive to these firms. Skills and memory are kept separate for each pod, meaning each team, so that a team's context stays its own.